**What a Managed Agents session record holds, lacks and locks**

Storing Claude Managed Agents sessions in your own database raises three questions for each value: is it on the session object, can it change later, and where does it come from if the API does not return it?

**Present on the object.** A session is a running agent instance inside an environment, and three fields describe that setup. `environment_id` identifies the environment, the template that configures container provisioning. `agent` is an object with the agent configuration. `resources` is an array of the attached files, repos and memory stores.

**Open to updates.** A stored copy can go stale, because an update may override `title`, `metadata`, and the session-local `agent.tools` and `agent.mcp_servers`. `budget` is narrower. It is the session's spend cap, present when one was set at creation, and afterwards it can only be changed or removed. Its amount is in cents, so "500" means $5.

**Locked at creation.** `vault_ids` lists the session's MCP credential references, and it is create-only. An update request that sets it is rejected, so a generic "save all fields" routine must leave `vault_ids` out of its update payload. Work that needs different vaults needs a session created with them.

**Absent from the object.** The session response includes no workspace field. This matters when you store a Console trace link of the form `https://platform.claude.com/workspaces/{workspace}/agents/sessions/{session_id}`. For a key in a non-default workspace, take the workspace ID from the Console URL bar or keep it as a config value alongside the API key, then save it in your own row.